**Worked example: reading a Get Workspace response**

A developer calls the Claude API's beta Get Workspace endpoint and receives HTTP 200 with a `BetaWorkspace` object. The example response has twelve top-level fields: `id`, `archived_at`, `compartment_id`, `created_at`, `data_residency`, `display_color`, `external_key_id`, `name`, `tags`, `type`, `user_profile_id` and `inference_data_privacy`. This excerpt shows seven of them:

```json
{
  "archived_at": "2024-11-01T23:59:27.427722Z",
  "created_at": "2024-10-30T23:58:27.427722Z",
  "data_residency": {
    "allowed_inference_geos": "unrestricted",
    "default_inference_geo": "global",
    "workspace_geo": "us"
  },
  "display_color": "#6C5BB9",
  "name": "Workspace Name",
  "tags": {
    "env": "prod",
    "team": "platform"
  },
  "type": "workspace"
}
```

The developer starts with `type`, whose value `"workspace"` confirms the kind of object. Next come the two timestamps, `created_at` and `archived_at`, each a string in the style of `"2024-10-30T23:58:27.427722Z"`. `display_color` holds a hex color code, here `"#6C5BB9"`.

`tags` is an object and not a list. Its keys and values are strings, so the team label is read as `tags.team`, which gives `"platform"`, and `tags.env` gives `"prod"`.

The geography settings are nested one level down, inside `data_residency`. That object has three members: `allowed_inference_geos`, which is `"unrestricted"` in this example, `default_inference_geo`, which is `"global"`, and `workspace_geo`, which is `"us"`. These are the values of one example Workspace, so the developer reads them from each response and does not hard-code them.